**I normally throw on any error event from a stream. Should I treat `BetaManagedAgentsSessionErrorEvent` in Claude Managed Agents the same way?**

Log it and carry on reading. In the C# SDK's beta Managed Agents API (`client.Beta`), a session error event isn't the signal to leave the read loop. If the session does give up, an idle event or a terminated event follows, and those decide when you stop. The error's type is available at `error.Error.Type.Raw()`:

```csharp
// In the switch on e.Value, inside await foreach (var e in stream.Enumerate()):
case BetaManagedAgentsSessionErrorEvent error:
    Console.Error.WriteLine($"Session error: {error.Error.Type.Raw()}");
    break; // leaves the switch only
```

End the loop on `BetaManagedAgentsSessionStatusTerminatedEvent`, or on a `BetaManagedAgentsSessionStatusIdleEvent` whose `StopReason.Value` is not `BetaManagedAgentsSessionRequiresAction`.